Jonas runs a nightly documentation job with `claude -p`. A background helper agent hands parts of the work to further helpers, and the whole chain can take well over ten minutes. His environment sets `CLAUDE_CODE_FORK_SUBAGENT=0`.

Two changes in Claude Code 2.1.328 (November 19, 2026) concern him. First, subagents in `claude -p`, the Agent SDK, desktop and VS Code were changed to wait for their own subagents by default when `CLAUDE_CODE_FORK_SUBAGENT=0` is set. Second, with that setting, `claude -p` counts a background subagent and those it waits for against one 10-minute wait. The nested helpers share that wait and don't each get their own.

For a longer chain, Jonas raises `CLAUDE_CODE_PRINT_BG_WAIT_CEILING_MS` in the job's environment. Both changes were reported for sessions where `CLAUDE_CODE_FORK_SUBAGENT=0` is set.